**Reference Card: Two Prompt Skeletons for Consistent Claude Responses**

**Skeleton A: a support prompt grounded in retrieval**

Retrieval ties Claude's answers to a fixed set of information. Anthropic's IT support prompt assembles five parts in this order:

| Order | Part | Wording in the example |
|---|---|---|
| 1 | Role linked to the knowledge base | "You're our IT Support AI that draws on knowledge base data." |
| 2 | Entries | A `<kb>` block of `<entry>` elements |
| 3 | Priority rule | "When helping users, always check the knowledge base first." |
| 4 | Required format | "Respond in this format:" and a `<response>` template |
| 5 | Self-test | "Write some test questions for yourself and answer them using the knowledge base, just to make sure you understand how to use the knowledge base properly." |

Given two entries, Claude met the fifth part in that example by posing two user questions, one resolved by the password reset entry and one by the VPN entry.

**Skeleton B: a sample format for competitor analysis**

Constraining with examples means showing Claude a specimen of the output. Anthropic's specimen for competitor analysis is:

```text
<competitor>
  <name>Rival Inc</name>
  <overview>A 50-word summary.</overview>
  <swot>
    <strengths>- Bullet points</strengths>
    <weaknesses>- Bullet points</weaknesses>
    <opportunities>- Bullet points</opportunities>
    <threats>- Bullet points</threats>
  </swot>
  <strategy>A 30-word strategic response.</strategy>
</competitor>
```

The two prose fields state their lengths, 50 words for `<overview>` and 30 for `<strategy>`. The four tags inside `<swot>` share one placeholder that indicates a bulleted list.

**Picking one.** Skeleton A suits chatbots, knowledge bases and other tasks that need consistent context. Skeleton B suits work where several items must come back in one structure.